Thinking, the Claude Platform feature that lets Claude reason before answering, is supported by seven models in the Fable and Mythos families. The Fable models are `claude-fable-5-2`, `claude-fable-5-1`, and `claude-fable-5`. The Mythos models are `claude-mythos-5-2`, `claude-mythos-5-1`, `claude-mythos-5`, and `claude-mythos-preview`. Certain Opus, Sonnet, and Haiku models support it as well.